Intralinks and Datasite are virtual data room (VDR) connectors that are not among the integrations shipped with the `corporate-legal` plugin in Anthropic's claude-for-legal repository; the shipped set is Slack, Google Drive and Box. These two connectors, along with other VDR connectors, can be added to `.mcp.json`, the file where MCP servers are configured, when partner URLs are available.